**Q: Can I give one team access to fewer Claude models, or keep them from picking the top effort settings? I only see org-wide options so far.**

On Claude Enterprise plans, custom roles handle both. Open Organization settings > Roles, edit the role, and use the Models tab. There you control which Claude models the role can use and the maximum effort level members can select on each model. The same tab holds the role's default model and default effort level. These settings affect only members whose role is set to "Custom." A role can't grant a model that's disabled at the organization level, and Haiku models are always available and can't be disabled.